# Pairing session: what a harness may append around tool results

Two engineers were extending an agent loop that runs on Claude Sonnet 5.5, with Claude Haiku 5.5 used for smaller jobs.

**Ines:** The user typed "skip the migrations folder" while a search tool was running. I forwarded it as a system message right after the result, and the agent went into that folder anyway.

**Tomas:** Both of those models are trained against prompt injection through tool results. A system message in that spot can be taken for untrusted text and ignored. Put her sentence in the same `user` message, as a `text` block after the last `tool_result`.

**Ines:** Can our "run the tests" reminder ride in that block?

**Tomas:** No. A notice gets its own mid-conversation system message after that `user` message. And send it sparingly: Claude Sonnet 5.5 can ignore our instructions and reminders if one trails every tool result.

```
user    tool_result ... , text: "skip the migrations folder"
system  harness reminder (occasional)
```

**Ines:** Does the switch risk the preserved-thinking check, where replayed `thinking` blocks are compared with the history before them?

**Tomas:** Neither form edits anything already sent. They both append, so the check comes out the same.

**Ines:** Last one. Contributors edit the repository's `AGENTS.md`, and our user wouldn't vouch for it.

**Tomas:** Ask Claude to read it with a tool and leave its text out of the request. Or, after the next user message, append an `assistant` `tool_use` for our declared file-reading tool and immediately a `user` `tool_result` with the matching `tool_use_id`. Keep the pair, and add a new one under a new `id` per version.